**A certificate that differs partway through `/login`**

Suppose a Claude apps gateway's certificate is rotated while a developer is in the middle of signing in from Claude Code. The next sign-in request meets a certificate other than the one accepted at the start of `/login`, and the sign-in halts. Replicas that share an address but serve different certificates produce the same result, and so does TLS interception on the network path. The operator should present a single certificate for the hostname, and the developer restarts sign-in and checks the new certificate at the trust prompt. The error text is `The gateway's TLS certificate changed during sign-in: it no longer matches the one you trusted`.